Two tasks come first for anyone leaving an old Claude account for a new one under another email address. Cancel the old account's subscription if it has a Pro or Max plan, and get the phone number unlinked through the Support team. Once both are finished, go to Settings > Account and click "Delete Account," which permanently removes the old account and access to its saved chats.